**Claude doesn't show up in Add Widget on my iPhone at all. Is the app broken?**

No. iOS hides the widgets of apps that require Face ID or Touch ID. Touch and hold the Claude icon and tap "Don't Require Face ID."

Two related problems have different causes. If Claude is in the Add Widget list but Widgets (the entry for custom widgets that Claude makes in a chat) isn't, update to iOS 26.4 or iPadOS 26.4 or later and update the Claude app. If you see "This widget isn't available for this account," your plan doesn't include widgets. They're in beta on Pro, Max, and Ultra.